The help-desk team at a ferry operator wants an internal FAQ built from the questions that staff actually put to Claude. Their developer polls the Compliance API Activity Feed, the organization's event log, and gets plenty of rows without a single question or answer in them.

The feed was never going to hold that text. It tracks who did what and when: authentication, chat creation, file uploads, project changes, administrative actions, and similar resource events. Prompts and model responses stay out of it.

The wording lives behind the Compliance API's chat, message, and file endpoints, which return message bodies and file contents. Calls to them need a Compliance Access Key, created in claude.ai by the primary owner or an organization owner, with the `read:compliance_user_data` scope. These endpoints cover Claude Enterprise content only.